**Q: I'm new to this. Does it matter where we send Cowork's OpenTelemetry events, or is any logging tool as good as another?**

It matters, because the logs backend you choose determines the types of analyses you can perform on Cowork's events. There are three broad kinds:

- **Log aggregation systems**, such as Elasticsearch or Loki, give you full-text search and log analysis.
- **Columnar stores**, such as ClickHouse, give you structured event analysis and complex queries.
- **Observability platforms**, such as Honeycomb or Datadog, give you advanced querying, visualization, and alerting.

A team that mostly wants to search event text would lean toward log aggregation, while one that wants alerts would look at an observability platform. Cowork's OpenTelemetry monitoring is available on Team and Enterprise plans.